**For our model inventory I need the lifecycle details of Claude Mythos 5.1: launch date, status, end date, successor. What goes in each column?**

Here are the four entries:

- **Launch date:** Claude Mythos 5.1 was released on September 1, 2026.
- **Status:** Active (verification required), as only organizations verified through Anthropic's verification programs can use it.
- **End date:** Retirement comes no sooner than September 1, 2027. Record that as the earliest possible date, not as a scheduled shutdown.
- **Successor:** Claude Mythos 5.2 is the current Mythos model.

A migration guide covers what changes when moving from Claude Mythos 5.1 to Claude Mythos 5.2, and it is worth linking in the successor column.